# Worked example: sizing a credential helper token for long turns in Claude Desktop SSH remote sessions

An administrator wants turns in Claude Desktop SSH remote sessions to finish with users' laptops asleep. The Claude Code engine runs on the host with a token from a credential helper, and the gateway allows longer lifetimes. A helper token is chosen over a static key because it still expires.

**Inputs in this example**

* Longest turn: 6 hours.
* `inferenceCredentialHelperTtlSec`: 1800 seconds, or 30 minutes.

**Base lifetime.** The token should last for the longest turn plus at least `inferenceCredentialHelperTtlSec`, so 6 hours 30 minutes is the minimum. Raising the key wouldn't extend the token: it sets how long Claude Desktop caches the helper's output on the device.

**Gaps in the pre-turn check.** Claude Desktop checks the token before each turn that the user starts. In some cases the check doesn't apply and the engine keeps its token until the gateway refuses it, including these:

* A TTL of 120 seconds or less. The value 1800 is above 120.
* A restart of Claude Desktop, after a quit or for an update, since the engine started. Users are told to start long turns in a new session.
* A turn that Claude starts by itself. If such a turn ends 9 hours after the user's last message, the lifetime has to allow for those 9 hours.

**Exposure.** The longer token departs from the advice to prefer short-lived tokens. It stays on each host admitted by `sshHostAllowlist` where a user has started a session, and a copied token remains usable after the engine ends until it expires or is revoked at the gateway. A permission prompt still stops the turn during a disconnect.